**For a "reset to blank" button on our Managed Agents editor, I planned to send null for all four text-ish fields: name, model, system prompt, description. Any problem?**

Two of the four can't be blanked. Every agent in Claude Managed Agents (beta) needs a `name` and a `model`, so an update may replace them with new values but can never clear them. The other two work as you planned: `system` (written `system_` in the Ruby SDK) and `description` take whatever value you send, and `null` clears them. In Python, null is `None`:

```python
client.beta.agents.update(
    agent.id,
    version=agent.version,
    system=None,
    description=None,
)
```

Leave `name` and `model` out of that request and they keep their stored values.